A developer of a real-estate listing tool maintains a wiki table of every Claude Platform feature the product uses, with columns for platforms and data handling status. The newest row covers a step in which Claude Opus 5.5 scripts lookups across many neighborhoods and returns only matching homes.

That step uses programmatic tool calling, which lets Claude call your tools from code in a code execution container. In the HIPAA column, the correct entry is "Not eligible": programmatic tool calling is not HIPAA eligible. The zero data retention column also reads "Not eligible", with container data retained for up to 30 days.

The feature's stable status on the Messages API is a separate matter from HIPAA eligibility, so she records the two in separate columns. The row's endpoint is `/v1/messages` with the `code_execution` tool.